**Decision Guide: Fixed or Switching Transcript Language in Zoom RTMS**

A developer who receives transcripts from Zoom RTMS has to decide whether transcription should hold to one language or be free to change. The RTMS data types reference, part of the rtms skill in the Zoom plugin for Claude in Anthropic's knowledge-work-plugins repository, describes the two transcript media handshake controls that settle this. One is `enable_lid`, a boolean that turns Language Identification on or off. The other is `src_language`, which names the fixed transcription language being requested.

| Handshake setting | What RTMS does |
|---|---|
| `enable_lid: true` | Can switch languages automatically during transcription |
| `enable_lid` omitted | Can switch languages automatically during transcription |
| `enable_lid: false` | Stays on `src_language` and does not auto-switch |

**If speakers may move between languages.** Consider a meeting that opens in English and continues partly in Spanish, both of which appear in the reference's `RTMS_TRANSCRIPT_LANGUAGE` list (`LANGUAGE_ID_ENGLISH`, value 9, marked as the default, and `LANGUAGE_ID_SPANISH`, value 28). Set `enable_lid` to `true`, or omit it, and RTMS is permitted to change languages on its own as transcription proceeds.

**If transcription must remain in one language.** For a session that should be transcribed only in Japanese, request that language through `src_language` and send `enable_lid: false`. RTMS then keeps to the requested language and makes no automatic switch.

**If a transcript changed language unexpectedly.** Check whether the handshake included `enable_lid` at all. An omitted `enable_lid` permits automatic switching just as `true` does, and `false` is the setting that keeps RTMS on `src_language`.